**Q: Is there anything cheaper than Kling 3 Pro in QuickDesign for a plain loop? And what's `kling-o1-edit`?**

For a plain loop, the QuickDesign skill for `@quickdesign/cli` points to `kling-3-standard`. It describes that model as cheaper, with simpler animation, and says to use it for loops where Kling 3 Pro's quality bump isn't worth it.

`kling-o1-edit` is a different kind of entry in the Kling family. The skill lists it as an edit operation with a fixed cost of 64cr and calls it niche use. That fixed price contrasts with Kling 3 Pro, which has a discrete cost for each duration. To see the family's costs together, the skill suggests:

```bash
quickdesign cost --category video | grep kling
```